# Checklist: changing how a team authenticates to the Claude API

Changing credentials can produce 401 `authentication_error` responses from the Claude API. Work through these items before the change ships.

- [ ] **Pick a method that keeps credentials out of code.** One option is the `ANTHROPIC_API_KEY` environment variable. The other is to log in with the `ant` command-line tool and then construct the SDK client with no arguments:

  ```bash
  ant auth login
  ```

- [ ] **Leave only one credential variable set.** If `ANTHROPIC_API_KEY` and `ANTHROPIC_AUTH_TOKEN` both exist, the key takes precedence, and some older SDK major versions send both headers. A stale key then causes a 401 even though the token is valid. Search shell profiles and deployment settings, and unset whichever variable is not intended. For a move to tokens, that is:

  ```bash
  unset ANTHROPIC_API_KEY
  ```

- [ ] **Change the header in raw HTTP scripts, not just the value.** A script that swaps its key for an OAuth token while keeping `x-api-key` gets a 401. The token goes in `Authorization: Bearer <token>`.

- [ ] **Find out which header any proxy or gateway reads.** This item applies to teams that stay on API keys too. SDK and `ant` releases whose default API version is `2026-10-21` send the key as `Authorization: Bearer`, with Microsoft Foundry clients as the exception. A gateway that looks only at `X-Api-Key` causes 401 errors for those releases, so update it to read `Authorization`.